Three, six and three are the counts of required virtual methods for the event listeners of a Zoom Meeting SDK Custom UI app on Windows, as given by the partner-built Zoom plugin's example in anthropics/knowledge-work-plugins. The listener for the video container has the most, with 6 methods in `ICustomizedVideoContainerEvent`. The Custom UI manager's listener needs 3, defined by `ICustomizedUIMgrEvent`, and the screen-share render's listener also needs 3, defined by `ICustomizedShareRenderEvent`.